**Q: We route our developers through a Claude apps gateway with our own rates configured. How do I get the cost numbers people see inside Claude Code to agree with what the gateway records?**

Set `pricing:` in the gateway's `gateway.yaml` file. Claude Code 2.1.268 added pricing sync to the Claude apps gateway: once `pricing:` is set, Claude Code clients that are signed in receive the same rates through managed settings. The `/cost` command and telemetry then match the gateway's spend meter. Two conditions apply. The `pricing:` key has to be present in `gateway.yaml`, and the rates go to signed-in clients.